Ashwin Sreenivas, CTO of Decagon, offered a three-part forecast in Anthropic's case study on the Claude-powered customer support company. Consumers, he said, will have access to hyper-personalized, on-demand support at any hour. Businesses will be able to give all customers a white-glove experience "without breaking the bank." Human support agents can move away from repetitive questions and focus on building relationships and solving complex problems that require empathy and nuanced understanding.